**Tabs on Monday, spaces on Tuesday**

Elena joined a team whose repository asks for spaces, while her own long-standing preference file asks for tabs. Claude's output flips between the two, though she expected the team's instruction to win.

Both instructions are Claude Code rules. Hers is a user-level rule in `~/.claude/rules/`, which applies to every project on her machine, and the team's is a project rule in the repository's `.claude/rules/`. Claude Code loads user-level rules first and project rules after them, so the project rule sits later in Claude's context. That order isn't an override. Neither set takes precedence, and when a user rule and a project rule conflict, Claude may follow either one.

The remedy is to keep the two consistent. Elena removes the tabs line from her personal rule, leaving the project's spaces instruction as the only one on indentation.